An analyst at a publishing house compiles a monthly list of the connectors that staff have asked for in claude.ai. One entry from March is absent from April's pull, and nobody remembers touching it. The only person who had asked for it was an editor who left the company.

The editor's departure explains the gap. List Connector Requests (`GET /v1/organizations/connector_requests`) returns Connector Requests, each gathering members' asks for one connector in claude.ai's connector directory, and only current members' requests count. When a member leaves the organization, their requests stop counting. A Connector Request with no requester left is no longer returned at all.

The analyst should read the response as demand from present members rather than as a full history. The endpoint belongs to the Connectors API, which is in beta, needs the header `anthropic-beta: ce-connectors-2026-09-16`, and is available to Claude Enterprise organizations only.